**Q: I set `agent_completed` on my Claude Code notification hook, assuming it means "a background job succeeded." It fired on a failure once and sometimes never fires. Bug?**

Both behaviors can be expected. The `Notification` hook matcher `agent_completed` fires when a background session finishes or fails, so it tells you that the session ended, not that it succeeded. Word your notification text accordingly.

The silent cases have a likely explanation too: Claude Code fires `agent_completed` only while agent view is open. A background session that ends while agent view is closed doesn't trigger the hook. Keep agent view open if you rely on the alert, and type `/hooks` at the Claude Code prompt to confirm the hook is listed under `Notification`.